**Testing a verdict server without a tunnel**

Exposing a development server through ngrok or a similar reverse tunnel will not work when Claude Enterprise needs to reach it for allow or deny verdicts: those hosts are blocked under Anthropic's network policy. A domain under your own control is the place to run the server, even during testing. The address must also use `https://` on port 443, sit on a publicly routable host, and answer with no redirect in between. These are the conditions for the AI security server endpoint that Inference hooks call.